**Refactoring: splitting a shared Claude API federation rule between two AKS services (Python SDK)**

Two services on Azure Kubernetes Service, each with its own managed identity, authenticate to the Claude API through a single Workload Identity Federation rule. Revoking that rule would cut off both. One rule per identity lets either service be revoked while the other keeps working.

Create two rules. In each `match` block, set `claims.oid` to that identity's full object ID, `claims.tid` to the Microsoft Entra tenant ID, and `audience` to the exact `aud` of a decoded token, which rejects tokens issued for other applications. Give each service its own `ANTHROPIC_FEDERATION_RULE_ID`, then run this from inside a labeled pod:

```python
import os
from pathlib import Path

import anthropic
import requests
from anthropic import WorkloadIdentityCredentials


def get_entra_token() -> str:
    assertion = Path(os.environ["AZURE_FEDERATED_TOKEN_FILE"]).read_text()
    response = requests.post(
        f"https://login.microsoftonline.com/{os.environ['AZURE_TENANT_ID']}/oauth2/v2.0/token",
        data={
            "client_id": os.environ["AZURE_CLIENT_ID"],
            "grant_type": "client_credentials",
            "scope": "api://<APP_ID>/.default",
            "client_assertion_type": "urn:ietf:params:oauth:client-assertion-type:jwt-bearer",
            "client_assertion": assertion,
        },
        timeout=5,
    )
    response.raise_for_status()
    return response.json()["access_token"]


client = anthropic.Anthropic(
    credentials=WorkloadIdentityCredentials(
        identity_token_provider=get_entra_token,
        federation_rule_id=os.environ["ANTHROPIC_FEDERATION_RULE_ID"],
        organization_id=os.environ["ANTHROPIC_ORGANIZATION_ID"],
        service_account_id=os.environ["ANTHROPIC_SERVICE_ACCOUNT_ID"],
        workspace_id=os.environ.get("ANTHROPIC_WORKSPACE_ID"),
    ),
)

message = client.messages.create(
    model="claude-opus-5-6",
    max_tokens=1024,
    messages=[{"role": "user", "content": "Hello from the split rule"}],
)
print(next(block.text for block in message.content if block.type == "text"))
```

`<APP_ID>` is the client ID of the app registration that represents the Claude API audience, and `AZURE_CLIENT_ID` identifies the calling managed identity. They are not interchangeable.

The SDK performs the exchange at `POST /v1/oauth/token`. Success there is a `200` containing an `sk-ant-oat01-` prefixed `access_token` and `expires_in` in seconds. Failure is a `401` `authentication_error` reading only `Authentication failed`. In that case, look up the deny reason at `platform.claude.com/keys/workload-identity?tab=history` in the Claude Console, then decode the Entra token and inspect its claims.